**Omitting a field doesn't strip it from a Claude fallback retry**

If a setting from the original request keeps showing up on retries after a refusal, leaving it out of the fallback entry won't help, since omission means "keep." Removal takes an explicit `null`, and an override takes a new value. Within `output_config`, each subfield is kept, dropped or replaced individually. These are the entry rules of the beta client-side refusal fallback middleware in the Claude SDKs. Streaming requests in Ruby, Java, C# and TypeScript honor just an entry's `speed` and `model`.